**Agent Skills standard and Claude Code**

Agent Skills, found at agentskills.io, is an open standard that works across multiple AI tools. Skills in Claude Code, the `SKILL.md` instruction files that Claude adds to its toolkit, follow this standard. Claude Code also goes beyond it with additional features, among them invocation control, subagent execution and dynamic context injection. Those three are Claude Code extensions to the standard.